**`user_profile_billing_not_authorized`: meaning?**

It's the error for requests billed to a customer whose Linked billing connection has ended. Linked billing, in beta as part of Claude Platform OAuth, charges your app's requests to a customer's Claude organization for as long as that customer is linked. After the connection ends, such requests are typically refused within about 10 seconds. That holds if your app still exists and no new connection has replaced the ended one. Handle a second error as well: a request sent with the ended connection's access token can get `401 authentication_error` instead.